**Stopping the servers ahead of the database swap**

*Dispatcher is down and sandbox pods are gone. How do I stop the self-hosted Claude Managed Agents servers on Kubernetes before renaming the databases for my restore?*

Scale the server Deployment to zero, then wait until its pods have been deleted. Both commands target the `cma-server` namespace, and the wait times out after 90 seconds:

```bash
kubectl -n cma-server scale deployment/$server --replicas=0
kubectl -n cma-server wait --for=delete pod -l anthropic.com/role=server --timeout=90s
```

Here `$server` is a shell variable with the name of your server's Deployment. If it isn't set yet, fill it in first:

```bash
server=$(kubectl -n cma-server get deployment -l anthropic.com/role=server -o jsonpath='{.items[*].metadata.name}')
```

Once the server pods are gone, you can rename the current and restored databases.